**Need a test fixture.** Can someone paste a realistic idle event from Claude Managed Agents so I can mock it?

Here is an example `session.status_idle` payload:

```json
{
  "id": "sevt_456",
  "processed_at": "2026-04-07T04:27:43.197Z",
  "stop_reason": {
    "event_ids": [
      "sevt_123"
    ],
    "type": "requires_action"
  },
  "type": "status_idle"
}
```

The field your handler should branch on is `stop_reason`. It explains why the session stopped and what type of further action the user must take. In this example it is an object with its own `type`, `requires_action`, and an `event_ids` array holding `sevt_123`. `requires_action` is the state of a session that is blocked on a `user.custom_tool_result` or a `user.tool_confirmation`, so the mock suits a test of your tool-reply path.